**`filter[]` syntax on Get Artifact Activity**

`filter[]` is an optional query parameter of the Claude API endpoint `GET /v1/organizations/analytics/artifacts` that narrows the results. Each entry has the form `dimension:value`, for example `filter[]=rbac_group_id:{id}`. Entries repeated within one dimension combine with OR, and entries in different dimensions combine with AND. A request can carry at most 100 entries.

```bash
curl -G https://api.anthropic.com/v1/organizations/analytics/artifacts \
    -H 'anthropic-version: 2026-10-21' \
    -H "Authorization: Bearer $ANTHROPIC_API_KEY" \
    -d 'date=2026-09-01' \
    -d 'filter[]=product:chat' \
    -d 'filter[]=product:cowork'
```

This request matches artifacts from `chat` or `cowork`.